To find out which agents a coordinator may spawn as session threads in Claude Managed Agents, a developer reads an `agents` array that carries a full definition for each roster member. Entries in it are `BetaManagedAgentsSessionThreadAgent` or `BetaManagedAgentsAdvisor` objects. The array belongs to the object marked `type: "coordinator"`, which the beta Sessions API names `BetaManagedAgentsSessionMultiagentCoordinator`.